launch-your-agent, Anthropic's Claude Code skill for building on Claude Managed Agents, is started by cloning its repository and running Claude Code inside the folder:

```bash
git clone https://github.com/anthropics/launch-your-agent.git
cd launch-your-agent
claude
```

Once Claude Code is running, the user types:

```
/launch-your-agent
```

Nothing has to be installed for the skill itself. The skills in `.claude/skills/` are picked up automatically when Claude Code runs inside this folder.